The `stakeholder-summary` skill in Anthropic's commercial-legal plugin (claude-for-legal repository) begins its escalation reconciliation with a count. Before producing a summary, Claude is told to read the upstream review memo and tally the escalation targets, meaning the approvers the review named. It looks in two places: the routing / escalation block at the end of the review, or per-finding "escalate to [X]" tags. The tally is de-duplicated by approver name, so a reviewer named for two findings counts once.